**From an action in the claude-agent-sdk-demos email agent, can I patch a single field of the stored UI state? And what comes back if the state was never created?**

The UI State and Components Specification for the email agent in `anthropics/claude-agent-sdk-demos` adds a `uiState` object to `ActionContext`, the TypeScript context that action handlers receive, and it has two methods that work on whole objects. `uiState.set` sets or updates the entire state for a given ID, so changing one field means reading the object, editing it and writing all of it back. `uiState.get` resolves to `null` when no state exists for that ID, so check for null before using the result.

```typescript
uiState: {
  get<T>(stateId: string): Promise<T | null>;
  set<T>(stateId: string, data: T): Promise<void>;
};
```